A freelance illustrator keeps meaning to sort out her monthly charges, but she never sits down to do it, and she would rather send a quick message and have it handled. Rocket Money's financial agent, Rowan, is designed for that kind of request. Rocket Money is a personal finance app that millions of people use to track their spending, cancel subscriptions, negotiate bills and automate savings. Rowan, which is built on Claude, is reached by text message. The illustrator would write her question in plain language, and Rowan would do the work.